Opus 5.5 cost 78% less per solved task than Opus 5 on one long-horizon coding benchmark, according to Anthropic's guide "Building always-on agents," published November 13, 2026. On typical workloads, the guide put the reduction at 40%. Anthropic offered the comparison as an example of its claim that intelligence is becoming cheaper and that long-horizon tasks benefit the most. The 78% figure comes from a single benchmark and is measured per solved task.